**Q: I'm brand new to calling Claude from code, and my team is on Amazon Bedrock. Where can I learn the basics, like sending a request and keeping a chat going?**

Start with the "Working with the API" module of the "Claude with Amazon Bedrock" course on Claude Academy (academy.claude.com). It comes right after the course's overview of Claude models and has eight lessons:

- Accessing the API
- Making a request
- Multi-Turn conversations
- System prompts
- Temperature
- Streaming
- Controlling model output
- Structured data

"Making a request" and "Multi-Turn conversations" match the two things you mentioned. The module ends with a quiz on working with the API.